**`expected_version` in a Claude Desktop configuration write**

`expected_version` is a field in a POST to the Admin API's `desktop_config` endpoint, which replaces a Claude Desktop deployment's configuration. Its value is the `version` integer obtained when the configuration was read, or `0` when nothing has been saved yet. If anyone changed the configuration after that read, the write fails with `409`. When the field is omitted, the last writer wins.